An accounting firm that wants to look at a client's Ramp spend and that client's QuickBooks Online or Xero books side by side can do so inside Claude. The Claude marketplace lists a plugin made for this job, which opens each client's Ramp business for reading next to its books. That plugin is NumbersGame Ramp, which its listing also calls Numbers Game – Ramp.